**`mcp-publisher`**

`mcp-publisher` is the official command-line tool for publishing a Model Context Protocol (MCP) server to the MCP Registry. The Registry hosts only metadata, not artifacts, so the tool publishes the server's `server.json` file. There are two ways to install it: download a pre-built binary, with install commands available for macOS, Linux and Windows, or use the Homebrew package manager. The MCP Registry is currently in preview, and breaking changes or data resets may occur before general availability.